A consultancy gives Claude in Slack access to client code spread across many GitHub organizations. Onboarding another client suddenly fails with `400` and `repository_limit_exceeded`.

The access lives in a Bundle, managed through the Claude Tag API (beta, Claude Enterprise organizations only). Update Bundle Repositories enforces four limits, and only on requests that add an entry:

* 1,000 distinct entries in a list that you add to
* 32 GitHub organizations and personal accounts in which the Bundle holds access
* 5,000 individually named repositories with write access per GitHub organization or personal account
* 5,000 read-only repositories per GitHub organization or personal account

For a consultancy with many clients, the limit of 32 is the first to check. A request that only removes entries isn't subject to these limits, so finished clients can be taken out.